After a week of revisions, a startup's checkout prototype is approved. Rafael, the front-end engineer, is about to do what he has always done: take a screenshot of the mockup, paste it into a coding assistant, and ask for a rebuild from the picture.

Since the prototype was made in Claude Design, there is a direct path into his codebase. Rafael opens the menu under the design's name and chooses "Hand off to Claude Code." Claude Code then continues from the existing work instead of starting over from a screenshot. This handoff is meant for the moment when a design is ready to become software.

The connection runs the other way too. From Claude Code, the `/design` command creates a new design in Claude Design.